Champion recruiting for a Claude rollout, meaning the search for adopters who will drive usage in their departments, draws on two inputs. Anthropic provides per-user activity data, which helps admins uncover power users early on, and function leads can be asked for nominations. The target ratio is 1 champion per 25–50 users. The group should span different departments and mix technical with non-technical users. It should hold sceptics as well as enthusiasts, since a pilot made up only of enthusiasts gives false positives.